Ask your security team one question before erasing a compromised Claude Enterprise MCP tunnel's credentials: do they need evidence? A yes means that a single copy is set aside ahead of the deletion and kept afterward, and its home is encrypted offline storage. Whatever the answer, plan to delete all other backups. A certificate authority (CA) that you supplied yourself is included in the deletion too.